**Q: Honestly, can't I just wave through the checklist that pops up before the litigation plugin drafts my demand letter?**

The skill is written to prevent that. The pre-draft gate in `demand-draft`, part of the litigation-legal plugin in Anthropic's claude-for-legal repository, is a seven-item checklist run before any drafting:

1. Privilege filter
2. Admission risk
3. Accord-and-satisfaction
4. Settlement-communication posture
5. Privilege waiver scan
6. Tone posture
7. Factual accuracy

The skill tells Claude to stop if the user doesn't engage with the gate and to proceed only when the user has engaged with each item. In its words, "A blank-acknowledged checklist is worse than no checklist."